What does Anthropic learn about a GitHub Actions run that authenticates through Workload Identity Federation? Take a push by `octocat` to `main` that runs a workflow called `CI`. Its identity token reports `octocat` in `actor`, `CI` in `workflow`, `push` in `event_name` and `refs/heads/main` in `ref`. It also includes `repository` (`your-org/your-repo`), `repository_owner` (`your-org`), `sha`, `iss` (GitHub's issuer URL), `sub` and `aud` (for example `https://api.anthropic.com`). These fields are the token's claims, and the federation rule that governs Claude API access matches against them.